Two days before a holiday sale, the developer of a product-description tool for online sellers wants to move from Claude Fable 5.1 to Claude Fable 5.2. She assumes the throughput she has today will carry over.

The code change in Python is a new model name:

```python
model = "claude-fable-5-1"  # Before
model = "claude-fable-5-2"  # After
```

That ID applies on every platform except Amazon Bedrock, where requests send an inference profile ID such as `global.anthropic.claude-fable-5-2` to the `bedrock-runtime` endpoint.

Her assumption about throughput needs checking first. Claude Fable 5.1 and Claude Fable 5 share one rate limit, but Claude Fable 5.2 has its own, separate from that shared one. The room she has on Claude Fable 5.1 doesn't tell her what is available on the new model, so she should check her Claude Fable 5.2 rate limits before she moves production traffic.